**`room_control` and `room_controls`**

`zoom_rooms:update:room_control` and `zoom_rooms:update:room_controls` are two distinct Zoom Rooms scopes whose names differ by a single letter. The granular OAuth scopes reference of the partner-built Zoom plugin, in Anthropic's knowledge-work-plugins repository, assigns the singular form to the endpoint Use Zoom Room controls and the plural form to Update E911 digital signage. Each is listed with `:admin` and `:master` endings.

```text
Use Zoom Room controls       zoom_rooms:update:room_control:admin
                             zoom_rooms:update:room_control:master
Update E911 digital signage  zoom_rooms:update:room_controls:admin
                             zoom_rooms:update:room_controls:master
```